Working from a laptop with no cloud accounts, Emeka has fixed two unrelated problems in Anthropic's Ruby SDK and reformatted some lines on the way. He is ready to submit and unsure how to package and describe it.

The anthropic-sdk-ruby `CLAUDE.md` asks for one logical change per PR, against the current default branch, with formatting-only churn in its own commit. Emeka therefore opens two PRs.

Each description says what was wrong (a short before/after helps), what changed and what gives confidence: the failing-then-passing test, any manual verification, and what the sibling SDKs do when the change is visible on the wire. It also calls out behaviour changes and anything left unverified, such as having no mock server or no cloud credentials, rather than implying it passed. Emeka states plainly that he had no cloud credentials.